One shared settings file drives every model behind a pub-trivia app, and it holds a single "answer without deliberating" switch. On some models, the switch now produces 400 errors.

Thinking is the reasoning that a Claude model does before it answers, and the way to turn it off differs by model:

- **Claude Opus 5** accepts `thinking: {type: "disabled"}`, but only at effort `high` or lower. With `xhigh` or `max` it returns a 400.
- **Claude Sonnet 5.5** rejects `disabled` with a 400. Send `{type: "between_tools"}` at effort `high` or below instead.
- **Claude Opus 5.5, Claude Opus 5.6 and Claude Sonnet 5.6** can't turn thinking off at all. Effort is the only control on Opus 5.5, and `between_tools` returns a 400 on Sonnet 5.6.

The app should replace the global switch with a per-model setting that sends no off value to those last three models.